**A rising number as the measure of an MCP tool's progress**

Work done so far is expressed as a number when a tool built with the MCP Python SDK sends a progress update. The number may count files copied, tablets finished or seconds waited, and it may be whole or decimal. One rule applies: each value must be higher than the one before it, so repeating a value or going backward breaks the rule.

```python
for tablet in range(1, 13):
    await install(version, tablet)
    await ctx.report_progress(tablet)  # 1, 2, 3 ... 12
```

That number goes in the parentheses of `await ctx.report_progress(...)`, called on the tool's `ctx: Context` parameter.